On Monday morning, Fatima notices that Claude can no longer reach her team's issue tracker from VS Code. She also has a leftover connection from an experiment that she never uses. Both are Model Context Protocol (MCP) servers, which link Claude to external tools, databases, and APIs.

The Claude Code VS Code extension manages them in one dialog. She types this in the prompt box:

```text
/mcp
```

From the dialog she can sign in to a server, reconnect it, or turn it off. For the issue tracker, she tries reconnecting and signing in. For the experiment, she can either turn the server off or remove it. Removal from this dialog is available for servers saved at local, user, or project scope.